**Q: Someone on my team changed a memory and nobody's owning up. The Terraform listing shows when it happened, but where do I see who did it?**

The items from the `anthropic_beta_bedrock_memories` data source in the Anthropic Terraform provider give you the times. The `created_at` field records when the memory was created, and `updated_at` records when it was last changed, both as RFC 3339 timestamps. The author is recorded on the memory version. Take the item's `memory_version_id`, the `memver_...` ID of the version that holds the memory's current content, and look at `created_by` on the memory version it references. That field tells you who made the last change.